**Which error codes can an advisor failure have?**

*Writing a switch statement for advisor tool errors on the beta Messages API. Full list of codes?*

There are seven. When an `advisor_tool_result` block in the beta Messages API holds an error, its `content` is an object of type `advisor_tool_result_error`, and the `error_code` is one of these:

- `max_uses_exceeded`
- `prompt_too_long`
- `too_many_requests`
- `overloaded`
- `unavailable`
- `execution_time_exceeded`
- `model_not_found`

The error object itself has just `type` and `error_code`:

```json
{"type": "advisor_tool_result_error", "error_code": "prompt_too_long"}
```

Don't reuse the enum from the code execution tool's errors. `invalid_tool_input` appears in that list but not in the advisor list, and advisor codes such as `overloaded` and `model_not_found` are missing from it.